`closed` is the `status` value for a finished row in the quality register record of the claude-for-manufacturing plugin; the `ncr-writeup` skill closes a row on the user's word. The Quality Register page leaves a closed row out of every open count. It shows the row instead in the collapsed closed section, together with its `closed_at`, the timestamp of when the user said to close it.